A cloud (remote) session with `status` `pending` has no transcript until it starts, so the Claude Compliance API cannot serve its messages. The same is true of a `cse_...` session that was deleted, does not exist, or sits in an organization outside the key's read access. In all these cases, `GET /v1/compliance/apps/sessions/remote/{session_id}/messages` responds with HTTP 404, type `not_found_error`, and the message `Remote session not found.`